Interior Design AI is a plugin listed in the Claude marketplace. Its listing calls it a "room plan studio." The user supplies a room brief, meaning a description of the room to be planned, and the plugin turns that brief into a finished top-down furniture plan accompanied by a style palette. The completed plan is saved in the user's MegaScenes library.